# Design note: the state held by `MCPClient`

`mcp-client-rust`, the example Rust chatbot client for the Model Context Protocol (MCP), sits between an MCP server and Anthropic's Messages API. One struct holds what both sides need.

```rust
struct MCPClient {
    http: reqwest::Client,
    session: Option<RunningService<RoleClient, ClientConfig>>,
    tools: Vec<ToolDefinition>,
    output_schemas: HashMap<String, Validator>,
}
```

**`http`** talks to the Messages API. The constructor applies `REQUEST_TIMEOUT`, a constant of 120 seconds that covers each request.

**`session`** is the live connection from `rmcp`, the Rust MCP SDK. It is optional, and a new client has none.

**`tools`** lists the server's tools after conversion to Messages API form. A `ToolDefinition` has `name: String`, `description: Option<String>` and `input_schema: Value`, and a description of `None` is omitted from the serialized request.

**`output_schemas`** exists because rmcp leaves tool results unchecked. For every tool that declares an `outputSchema` (a JSON Schema for its structured results), the map stores a compiled `jsonschema::Validator` under the tool's name, and the client uses it on successful results.

Construction fills in only the HTTP client:

```rust
fn new() -> Result<Self> {
    Ok(MCPClient {
        http: reqwest::Client::builder()
            .timeout(REQUEST_TIMEOUT)
            .build()
            .context("Failed to build HTTP client")?,
        session: None,
        tools: Vec::new(),
        output_schemas: HashMap::new(),
    })
}
```

The struct has no field for the Anthropic API key, and `new` never looks for it. The key is read at the moment a Messages API request goes out. A developer without `ANTHROPIC_API_KEY` can therefore still start a server, connect to it and see its tool list.